**Promoting tool output to the system role so Claude takes it seriously**

*My scraper returns important page text, and I figured copying it into a `role: "system"` message would give it more weight than a tool result. Any downside?*

Don't do it. In the Claude Messages API, a system message is treated as coming from you, the application operator, and it takes precedence over user turns when the two conflict. When you use a mid-conversation system message to relay input, on supported models such as `claude-opus-5-6`, that input should come only from the conversation's own end user. Scraped pages, other tool output, retrieved documents and any other third-party content belong in `tool_result` blocks. Return the page text as the `tool_result` answering the scraper's `tool_use` call, and keep it out of the system role.